**Q: What exact text do I send Claude to get an agent config out of the plugin-dev template?**

The AI-Assisted Agent Generation Template, in the agent-development skill of the plugin-dev plugin for Claude Code, gives this generation prompt:

```
Create an agent configuration based on this request: "[YOUR DESCRIPTION]"

Return ONLY the JSON object, no other text.
```

Two things have to be in place when you send it. The agent-creation-system-prompt must be loaded, and `[YOUR DESCRIPTION]` must be replaced with your agent requirements, such as the task the agent handles and when it should be triggered. The last line asks for the JSON object alone, which you convert into an agent file in a later step.